**Q: My understanding is that the CorralData connector can write as well as read, and that I don't have to type SQL myself. Correct?**

Yes on both points. The CorralData connector gives Claude read and write access to CorralData boards, datasets and widgets. With it, Claude can run SQL and validate it, build dashboards and data apps and update existing ones, and manage filters and schemas. According to the Claude marketplace listing, all of this works through natural language via AskCorral, so you describe the query or dashboard change you want in ordinary words. Because the access includes writing, a request can change what is in CorralData as well as report on it.